The IDs of the agent and its cloud environment in the copilot-kit-ag-ui quickstart (a Claude Managed Agents finance assistant with a CopilotKit interface) are recorded in a file called `claude-lock.json`. Both resources are defined as files, the agent under `agents/` and the environment under `environments/`. What turns those files into live resources and writes the lockfile is `ant apply --yes agents environments`. A repeat run is a no-op as long as the files stay the same.